**Which commands reach a busy background session immediately**

Most commands sent to a working background session from a peek in Claude Code's agent view wait until the current turn finishes. Claude Code v2.1.287 introduced that timing, and applied it even to commands that normally execute instantly at the session's own prompt. A few skip the wait. Halting a session at once takes a peek reply that is exactly `/stop` (v2.1.287). From v2.1.290, `/usage`, `/rename`, `/effort`, and `/model` also took effect right away on a working session. Agent view remains a research-preview feature.